Prompts and traditional tools are two of the options that Anthropic compares with Agent Skills and MCP servers as ways to extend an agent. Prompts are conversation-level instructions for one-off tasks. They load in every conversation they are included in and are always in context, so the same guidance gets repeated across conversations. Traditional tools are fixed functions that are always available, with their descriptions in context. Anthropic lists their trade-off as the fact that the model can't always modify or extend them.